**A missing setting that should not be read as off**

When a Claude Compliance API caller requests effective settings for an organization other than the one in which its API key was created, one setting can be left out of the `SettingRetrieveResponse` object. Treating that gap as a disabled value would be a mistake, since absence is not evidence that the setting is turned off. The setting subject to this caveat is `smart_reports_attribution_enabled`.